**Asking before the connection is ready**

Every morning Dmitri, a site reliability engineer, launches Claude Code and counts to thirty before typing, because his monitoring integration is slow to come up and he assumes an early question would miss it.

The ritual is unnecessary. When a request needs tools from a Model Context Protocol (MCP) server that is still connecting in the background, Claude waits for that server before continuing. The mechanism depends on the Claude Code configuration:

- With tool search, the default, where Claude searches for the tools it needs, the wait happens inside the `ToolSearch` call.
- Without tool search, Claude uses the `WaitForMcpServers` tool instead.

Dmitri can ask about last night's alerts right away. On the default configuration, the wait for his monitoring server takes place within `ToolSearch`.